**An accepted risk tied to one value**

Accepting a risk on an automatic Security posture control covers the value that the check read at the time. While the check reads a different value, the attestation does not apply. The Claude Compliance API reports why in `state`. If the check now passes, the state is `check_passing`. If it fails on some other value, or the accepted risk was already recorded as ended, the state is `setting_changed`. A reached end date gives `review_due`, which is reported only when neither earlier reason applies; `check_passing` takes priority over both others.